A developer behind a podcast-editing tool has a Python backend and needs the "close my account" button to also remove the customer's record on Claude Platform. She was about to hand-write an HTTP call for it.

The Anthropic Python SDK already has the method. The record is a user profile, created per end customer, and `profile_id` below holds the `uprof_` ID stored at creation time:

```python
client = anthropic.Anthropic()

deleted = client.user_profiles.delete(profile_id)

print(deleted.id)
```

The response repeats the ID, readable as `deleted.id`, and carries `"type": "user_profile_deleted"`, which gives her something to log as confirmation. The client needs credentials for the organization that created the profile. She should stop sending the ID on the customer's Claude API requests before running this code, and remember that the delete can't be undone.